**Does a proxy hide what Claude reads in a session?**

Anything Claude reads or writes while working in a Claude Code session gets to Anthropic, and the session's transcript is one route it takes. Sessions without a proxy behave this way, and routing a session's traffic through a proxy in your own network doesn't change it, including when that proxy is the self-hosted Agent Proxy.